**Claude can run shell commands in the code execution container, so I can just have it install whatever Python package I need, right?**

No, that won't work. The container behind the Claude API's code execution tool is fully sandboxed and has no internet access, so no other packages can be installed at runtime. Claude does have a shell through `bash_code_execution`, but shell access doesn't bring network access with it.

What you can rely on is Python 3.11 and the pre-installed libraries. These include pandas, numpy, scipy, scikit-learn and statsmodels for data science, matplotlib and seaborn for visualization, and file processing libraries such as openpyxl and pypdf. Check that your task can be done with the pre-installed set before you design around a particular package.